**Finding the ID of a Claude API request from Python**

Getting at a request's ID became easier in the Anthropic Python SDK over three releases. The first step, on 2024-07-10 in version 0.31.0, improved access to the request-id header. For streaming, a getter named `request_id` arrived on 2025-01-21 in version 0.44.0. For object responses, version 0.40.0 of 2024-11-28 supplied a property whose name begins with an underscore: `._request_id`.